**Q: Smart Embed, Rivet, Probe SDK: I keep seeing these names in the Claude Zoom plugin. What is each guide for?**

All three appear in the use-case index of `zoom-general`, a skill in the partner-built Zoom plugin in anthropics/knowledge-work-plugins.

"Zoom Phone Smart Embed CRM Integration" integrates Smart Embed events, Phone APIs, and CRM workflows with migration-safe data handling, for CRM dialer and call logging flows. "Rivet Event-Driven API Orchestrator" builds a Node.js backend that combines webhook handling and API orchestration with Rivet. "Probe SDK Preflight Readiness Gate" runs browser/device/network diagnostics before a meeting or video session workflow is launched.